**Anthropic-hosted Claude Code cloud environments: the session VM**

Anthropic-hosted Claude Code cloud environments give each session a fresh virtual machine (VM) running Ubuntu 24.04 on x86_64. Your own operating system and CPU architecture have no effect on that choice. The VM comes with your repository cloned and common toolchains pre-installed. Sessions that your organization routes to a self-hosted environment run on your own runners instead, with the tools that your runner image provides.